Planned Interim Analyses, section 9.4.6 in the clinical-trial-protocol skill from Anthropic's life-sciences repository, assigns clear roles when a trial includes interim looks at its data. The DSMB (data and safety monitoring board) conducts the analyses, and the investigators and the sponsor remain blinded. The DSMB then recommends whether to continue, modify or terminate the trial. Should the trial stop early, the reason, the results and the analyses conducted are reported.